`OpportunityContactRoles` is a child object of a Salesforce Opportunity, not a column on it, so it is read with a subquery:

```sql
SELECT Id, (SELECT ContactId, Role FROM OpportunityContactRoles) FROM Opportunity WHERE Id = ...
```

The `crm-autopilot` skill in Anthropic's small-business plugin reads it to find out whether the participants in an email or meeting are on the opportunity. The inner query selects each entry's `ContactId` and `Role`.